**`/schedule list`, `/schedule update` and `/schedule run` in the Claude Code CLI**

The `/schedule` command in the Claude Code CLI manages cloud scheduled tasks, formerly called routines. These are saved configurations (a prompt, repositories and connectors) that run automatically, and the feature is in research preview. Three subcommands cover routine management:

```
/schedule list
/schedule update
/schedule run
```

`/schedule list` displays your scheduled tasks, `/schedule update` changes one of them, and `/schedule run` starts one immediately. Cloud scheduled tasks are available on Pro, Max, Ultra, Team and Enterprise plans.